Dmitri works as a penetration tester, and he believes he has spotted a weakness in one of Anthropic's systems. It has nothing to do with what Claude says in a conversation; it looks like an ordinary security hole. He wants to tell the company properly instead of guessing at an email address or posting about it.

For a security vulnerability, Anthropic points researchers to its Responsible Disclosure Policy. That policy includes a section titled "How to Submit a Report," so Dmitri should review the policy and follow that section when he sends in his finding. Anthropic says it appreciates security researchers who identify and report potential vulnerabilities in good faith. Had his discovery been a jailbreak, a prompt injection or a harmful output from Claude, it would go to the Model Safety Disclosure Program on HackerOne instead.